**How to inspect a project with Anthropic's Compliance API**

The project endpoints in the Apps section of Anthropic's Compliance API can be called in sequence, from a list of projects down to a single document.

1. **List the projects.** Call `GET /v1/compliance/apps/projects`. The endpoint returns project metadata, offers filtering, and sorts its results chronologically by `created_at` in ascending time, so earlier projects come first.

2. **Open one project.** Call `GET /v1/compliance/apps/projects/{project_id}` to get detailed information for that specific project.

3. **See what is attached.** Call `GET /v1/compliance/apps/projects/{project_id}/attachments`, which lists the files and documents attached to the project.

4. **See the collaborators.** Call `GET /v1/compliance/apps/projects/{project_id}/collaborators`. The list covers three kinds of entry: users, groups, and organization-wide grants on the project.

5. **Check a document's metadata.** Project documents are addressed by `document_id` on a path that contains no project identifier. `GET /v1/compliance/apps/projects/documents/{document_id}/metadata` returns the metadata and leaves out the content body.

6. **Read the document.** Drop the `/metadata` suffix and call `GET /v1/compliance/apps/projects/documents/{document_id}` to get the document's content and detailed information.

Two of these paths also accept the `DELETE` method:

```
DELETE /v1/compliance/apps/projects/{project_id}
DELETE /v1/compliance/apps/projects/documents/{document_id}
```

The first deletes a project for compliance purposes, and the second deletes a project document for compliance purposes. Because each shares its path with a read operation, the HTTP method alone separates fetching the item from deleting it.